**A repository that works in the channel but not in a private message**

Anneke, a mobile developer, saw Claude open a pull request against the team's app repository from a Slack channel. She then messaged `@Claude` one-to-one about the same repository, and the session couldn't work with it.

Claude Tag treats the two places differently. For a user who has connected a Claude account, a one-to-one DM session runs on that user's own claude.ai account, and it can only work with repositories connected on that account. Anneke can connect the repository on her own account, or make the request in the channel where it worked before.

Authorship doesn't change between the two. A pull request opened from a DM is authored by the Claude GitHub App, the same as in channels, so reviewers will see the app as the author rather than Anneke.